**Q: I've never configured anything like Workload Identity Federation before. How will I know I set it up properly on the Claude Platform?**

The Claude Console has a guided setup flow for configuring workload identities, and it checks your work as you go. The flow validates each step, then finishes with a test command that confirms your workload can authenticate. Workload Identity Federation (WIF) is the Claude Platform feature that lets a workload use an identity it already has, such as a GCP service account or a GitHub Actions token, to obtain short-lived credentials in place of a static API key. Anthropic also provides setup guides for each identity provider.